The Pull Request Review Crew, a Claude Agent SDK project in Claude Quickstarts (GitHub repository anthropics/claude-quickstarts), is a set of agents that reviews pull requests. It rates the risk of each change and leaves one comment containing its fixes. There are two ways to run the crew: in GitHub Actions or from the command line.